**Is substring matching on Claude's tool input safe?**

*I've always searched the serialized tool input for a path string instead of parsing it. It has worked so far, so can I keep it?*

Replace it. Never match raw strings against the serialized arguments that Claude sends in a tool call on the Claude API. Escaping of forward slashes and Unicode varies between Claude model versions, so a check that passes today can fail on a newer model. Decode the JSON first with `json.loads()` in Python or `JSON.parse()` in JavaScript, then inspect the values. This Python example uses a sample input with a `path` field:

```python
import json

raw = r'{"path": "docs\/intro"}'

print("docs/intro" in raw)                      # False
print(json.loads(raw)["path"] == "docs/intro")  # True
```

The parsed check succeeds whether or not the slash is escaped.